**Fixing a self-hosted runner's SSH connection to Bitbucket**

The instructions for restoring SSH access to bitbucket.org from a Claude Code self-hosted runner are in that runner's log, as SSH config steps. Either you carry them out, or you pass the job to the team responsible for managing the runner. A self-hosted environment signals the need with `could not reach bitbucket.org over SSH` or with `This runner couldn’t reach bitbucket.org over SSH`.